**To get a removed plugin back into our Claude Tag Bundles, I'm told to clear its group settings. Anything to watch for?**

Two prerequisites and one side effect. The Claude Tag API (beta, Claude Enterprise only) restores a removed plugin only when your organization has no restriction on changes and the plugin still meets all the conditions for adding plugins. Meeting them might mean clearing its `not_available` settings or group settings, and doing so can make the plugin available to more members. Write those settings down before you clear them. Add the plugin to each Bundle that needs it, and restore the settings only after it's back in every one.